**Zoom Rooms device profile endpoints**

The device profile endpoints for Zoom Rooms number five in the granular OAuth scopes reference of the partner-built Zoom plugin, hosted in Anthropic's knowledge-work-plugins repository. According to that reference, every one has an `:admin` scope and a `:master` scope. Four use the resource `device_profile`, and the list endpoint uses `list_device_profiles`.

```text
List device profiles     zoom_rooms:read:list_device_profiles
Get a device profile     zoom_rooms:read:device_profile
Create a device profile  zoom_rooms:write:device_profile
Update a device profile  zoom_rooms:update:device_profile
Delete a device profile  zoom_rooms:delete:device_profile
```